**Choosing a Region and an owner for an end customer's EFS storage**

Start with the Region in which an end customer's Amazon Bedrock project is going to live, because the storage for Enterprise Frontier Safeguards (EFS) must be created there too. That storage consists of an S3 bucket and a KMS key. Creating them is the job of whichever party will hold them: either the platform that serves Claude through Bedrock, or the end customer itself. In both arrangements, the procedure is AWS's own bucket and key instructions.